Three reviewers are commenting on three different copies of the same checkout prototype, because Elif has been emailing the HTML file after each change. One test participant opened a version that was a week old.

Claude Cowork can publish the prototype as an artifact, which gives every reviewer and test participant one link. A file that gets emailed around goes stale, and the shared link replaces it. Elif asks Cowork:

```
Publish that prototype as an artifact. Add a small "v2, v3" version stamp in the corner.
```

The stamp shows people which version they are viewing. To refresh the artifact after the design changes, she re-runs the skill that built the prototype, such as her customized `/design-handoff` from the Design plugin, or schedules it to run.